**Q: I wrote a Claude Code skill with `model: opus`. On a cloud provider like Bedrock, which Opus version does it actually run?**

It runs the session's version of Opus. Claude Code 2.1.354 (December 21, 2026) changed skills and commands that specify a model family to use the session's version of that family. The family names covered are `opus`, `sonnet` and `haiku`, written like this:

```yaml
model: opus
```

The change applied on three providers: Amazon Bedrock, Google Cloud's Agent Platform and Microsoft Foundry. A command marked `model: sonnet` on Foundry therefore uses the session's version of Sonnet, and one marked `model: haiku` on Agent Platform uses the session's version of Haiku.